On a 13-inch laptop, Tomás wants the cards next to his conversation out of the way while he reads a long answer, and back again afterwards.

Those cards are the session details panel in the Code tab of Claude Desktop, and they can be toggled. Tomás clicks **Hide session rail** in the session's title bar, and later **Show session rail**. The commands can also be found under **View options** in the title bar's **⋯** menu. When the title bar shows an **Activity panel** button instead, clicking that button does the job.

The panel can also disappear when a mod's backdrop shows. In that case, **Show session rail** or **Activity panel** brings it back. If Tomás still doesn't see the panel after these steps, he should check which Code tab layout he has.